Mei, a consultant with a sprained wrist, records voice memos on her phone and pastes the transcripts into Claude's pane in Office. She would rather speak her requests there directly.

Dictation in Claude's Office add-ins (Claude for M365) turns speech into text, but it is available only when users sign in with a Claude account and inference goes to `api.anthropic.com`. If her firm connects through Amazon Bedrock, Google Cloud Vertex AI, Microsoft Foundry or an LLM gateway, she will not have it. Where it is available, the add-in sends the user's Claude access token and streams the user's audio over a WebSocket connection to `pivot.claude.ai`. That host forwards both to Anthropic's transcription service and returns the transcribed text. This makes dictation an exception to the rule that content travels only to the inference provider.